A refusal that arrives mid-stream is billed at normal rates, and one that comes before any output still counts against rate limits. On the billing of those pre-output refusals, readers are pointed by link to the "How refusals are billed" docs. This guidance was written into a skill updated in Claude Code 2.1.282, the `claude-api` skill.